**`webEventConsumer.event` in Zoom Rivet**

`webEventConsumer.event(name, handler)` is how a Rivet `TeamChatClient`, the client for Zoom Team Chat, subscribes to webhook events. It takes an event name and a handler function. In the getting-started pattern of the Zoom plugin in Anthropic's knowledge-work-plugins repository, the event name is `"chat_message.sent"`, and the handler destructures `payload` from its argument and logs it.

```javascript
teamchatClient.webEventConsumer.event("chat_message.sent", ({ payload }) => {
  console.log("event", payload);
});
```